# How to set up short-lived gateway tokens on a self-hosted Claude Managed Agents server

These steps apply to a self-hosted Claude Managed Agents server with `inference.provider: gateway` and `inference.credentials.supplier: oauth_exchange`. The server gets a signed assertion from an HTTP callback and can then exchange it for a token that it sends to the model gateway.

1. **Name the callback.** Set the required `assertion.url`.
2. **Authenticate to it.** `assertion.auth.type` is required. With `mtls`, give the client certificate's path in `cert_file` and its private key's path in `key_file`. With `bearer_file`, give the token file's path in `token_file`.
3. **Decide on an exchange.** If you skip the whole `exchange` group, the server passes the callback's result straight to the gateway. An exchange needs `token_url`, the OAuth token endpoint, and `grant_type`.
4. **Authenticate to the token endpoint.** For a client secret, set `exchange.auth.type` to `client_secret_basic` or `client_secret_post`, and point `secret_file` at the file that holds the secret. Setting `exchange.auth` makes `client_id` required.
5. **Add trusted certificate authorities if needed.** Each destination has its own PEM file path: `assertion.auth.ca_file` for the callback and `exchange.ca_file` for the token endpoint.

This fragment covers the credentials only, with example addresses and paths:

```yaml
inference:
  credentials:
    supplier: oauth_exchange
    assertion:
      url: "https://assert.example.com/sign"
      auth:
        type: mtls
        cert_file: /secrets/client.crt
        key_file: /secrets/client.key
        ca_file: /secrets/callback-ca.pem
    exchange:
      token_url: "https://idp.example.com/token"
      grant_type: "urn:ietf:params:oauth:grant-type:jwt-bearer"
      client_id: "cma-gateway-client"
      auth:
        type: client_secret_basic
        secret_file: /secrets/client-secret
      ca_file: /secrets/idp-ca.pem
```

Restart the servers after editing the file, and check that they started.